The proposal-builder skill in Anthropic's Small Business plugin has an output template whose first rule reads "Lead with the number." Claude is told to put the price at the top of the review it writes for the business owner, since the price is what the owner opens the message to see. In the template's structure, the total appears in bold directly under the proposal heading.